Members of a coworking space tend to save up their gripes. A typical note mentions a dead door badge, a question about meeting-room credits and a wish for better coffee, and the router must send it to one queue. The developer, using `claude-haiku-5-5` on the Claude API, has tried cutting each note down to its first sentence, which often discards the part that matters.

When customers present multiple issues in a single interaction, Claude might have difficulty identifying the primary concern. The solution is to clarify in the prompt how intents (the things a customer wants) are prioritized. Claude can then better rank the intents it extracts and pick the main one. The coworking space might write: "Building access outranks billing, and billing outranks suggestions. Return the highest-ranked intent present."